**Q: My team needs the right answer on the first attempt, every single time. I figured that means we should jump straight to a multi-agent setup. Is that what Anthropic recommends?**

Not as the immediate step. Anthropic's guide to building effective AI agents does advise avoiding a single agent when you need the perfect answer on the first try, 100% of the time, and it points to a multi-agent architecture for complex problems or the highest level of accuracy. It adds a check before you scale, though: consider whether giving your single agent specialized skills might meet your accuracy requirements more efficiently. Skills are modular capability packages that equip an agent with domain knowledge, workflows and tool integrations beyond its base capabilities.